A warehouse supervisor finds a parcel whose tracking has stopped updating, a shipment record with a mistake in it, and a stack of returns waiting to move forward. She wants help making these changes but does not want anything altered without her say.

Through the AfterShip Post-Purchase plugin, Claude can act on AfterShip data with the user's confirmation. It can correct shipment records, retrack stalled parcels, mark a final delivery status, and move returns through approval, receiving, and resolution. Because these actions need her confirmation, the supervisor gives the go-ahead before Claude makes the changes. The plugin's listing also says the actions are always scoped to the user's organization and the user's own AfterShip role, so Claude works within the supervisor's organization and the role she holds in AfterShip.